**Self-hosted Managed Agents: the single exception**

Self-hosted Managed Agents are eligible under legacy zero data retention (Legacy ZDR), and they are the only such exception within Claude Managed Agents. The exception does not extend to HIPAA readiness. Apart from it, no feature in Claude Managed Agents is eligible for either arrangement. The platform features eligibility table, although it lists features that relate to both products, reports each feature's eligibility in the Messages API.